"Never delete a repository" sits in capital letters in the instructions of a web agency's project-setup agent. The developer would prefer that the agent simply lacked that ability while keeping every other GitHub tool.

With the MCP connector in Claude Managed Agents (beta), a single tool can be turned off in the `mcp_toolset`, the `tools` entry that governs what a Model Context Protocol (MCP) server exposes. Because all tools are enabled by default, the developer leaves out `default_config` and disables only the unwanted one:

```json
{
  "type": "mcp_toolset",
  "mcp_server_name": "github",
  "configs": [{ "name": "delete_repository", "enabled": false }]
}
```

The `name` is the bare tool name that the server reports. Everything not listed stays on. If tools that the operator adds later should stay off until reviewed, the opposite pattern fits: `default_config.enabled` set to `false`, with wanted tools enabled by name.